`tool_result` blocks, which return tool outputs to Claude, follow a fixed layout in the Claude API after a turn with multiple `tool_use` blocks (tool call requests). The next user message holds one `tool_result` for each `tool_use` block, and all of them travel in that single message. Running the calls concurrently or sequentially makes no difference to this. Any text in the message comes after the last `tool_result` block. Following both rules keeps parallel tool use working.